**Q: In the Claude Agent SDK, Claude's questions come with a `header`. Is that the text I should show as the question? How much room does it need?**

No, the full text to display lives in the `question` field. In the input of `AskUserQuestion`, the tool Claude uses for clarifying questions, `header` is only a short label for that question, and it is limited to 12 characters at most. A question reading "How should I format the output?" might carry the header "Format", and "Which sections should I include?" might carry "Sections". When you size the element that shows the label, 12 characters is the ceiling to plan for.